A student building a terminal study assistant in Rust has been assembling request bodies for Claude by gluing strings together, and he keeps misplacing commas. He wants the smallest set of types that covers sending a conversation with tools and reading the answer.

The Rust tutorial for building a Model Context Protocol (MCP) client calls Anthropic's Messages API directly over `reqwest`, with one serde struct for each direction:

```rust
#[derive(Serialize)]
struct MessagesRequest<'a> {
    model: &'a str,
    max_tokens: u32,
    messages: &'a [Message],
    tools: &'a [ToolDefinition],
}

#[derive(Deserialize)]
struct MessagesResponse {
    content: Vec<Value>,
}
```

The request has four fields: `model`, `max_tokens`, `messages` and `tools`. `Message` is one conversation turn, and `ToolDefinition` is a tool in Messages API form. The response type reads a single field, `content`, as a list of raw `serde_json::Value` blocks. The tutorial's constants are the model `claude-haiku-5-5` and a token cap of 10000.